Priya maintains a logistics backend and has six tickets on her board. She wants several Claude Code sessions working at once, where each session is a full Claude Code instance on its own task, but two of the tickets both change the same routing module.

Anthropic's AI-native SDLC playbook, written by Louis Claxton and dated August 21, 2026, tells the engineer to divide work by file. Tasks that touch different files can run in parallel. To find them, the engineer reads the plan produced in the playbook's plan mode play (Stage 3: Build) and looks for where the work is independent. Tasks that share files run in a single session, one after another.

For Priya, the two routing tickets go into one session in sequence, and the other four are candidates for separate sessions if the plan shows their files do not overlap. Each session knows nothing about the others.